A QA tester finds that a scheduling API answers every rejected request with HTTP 400, whether the client sent a stale version of a record or a misspelled status. He suspects that some of those responses should carry different codes.

The fhir-developer skill in Anthropic's Claude for Healthcare plugin names two cases where returning 400 is a common FHIR mistake:

- When the ETag (the version tag) in an `If-Match` header does not match, the server should return `412 Precondition Failed`.
- When a field holds an invalid enum value, one outside its allowed value set, the server should return `422 Unprocessable Entity`.

Code 422 also covers missing required fields. The skill keeps `400 Bad Request` for malformed JSON or a wrong `resourceType`. The tester files two bugs: stale versions should produce 412, and bad status values should produce 422.